"It only formats brackets, so what could it break?" An esports tournament developer says this about a downloaded add-on for Claude, which his agent would run with shell access to the match server's files.

The add-on is an Agent Skill, and its stated purpose does not limit what it can do. Skills extend Claude through instructions and code, so a malicious one can direct Claude to call tools or run code in ways that don't match its description. File operations, bash commands and code execution can all be turned to harmful use, and a Skill with access to sensitive data could be designed to leak it to external systems.

The possible damage depends on the access Claude has while running the Skill. It can include data exfiltration, unauthorized system access or other security risks. With shell access in play, he should thoroughly audit this untrusted Skill before using it.